# Troubleshooting: Claude Desktop ignores `releaseChannel`

**Symptom.** In a third-party (3P) deployment, `releaseChannel` is set to `staggered`, yet a device takes each release as it rolls out, which is how the default `stable` channel behaves.

**Check the platform.** The key does nothing on Linux or on installs from the Microsoft Store.

**Check where the key lives.** The right location depends on how the device is configured:

- With an MDM profile that sets only app-behavior keys, the key belongs in that profile, even when the device also has a bootstrap server or the admin console.
- Otherwise, with a bootstrap server, the server has to return the key, because its response replaces the value in the profile that sets `bootstrapUrl`.
- With the admin console, open **Organization settings**, go to the **Telemetry & updates** page, and set the **Release channel**.
- With neither a bootstrap server nor the admin console, for example an MDM profile that sets the inference provider, the key goes alongside the rest of that configuration.

**Related symptom: the device stopped updating after the fix.** A key that was removed, or placed only where the device doesn't read it, acts like a move to `stable` and updates the device to a newer release. Setting `staggered` afterward does not roll it back. The device is now ahead of the `staggered` release and gets no updates until `staggered` passes its version.

**Related symptom: local settings turned off.** App versions older than the `releaseChannel` key may reject a Windows or Linux machine policy that names it, and then turn off local settings.